A museum's kiosk team has Claude step through their touchscreen exhibit on a test machine. Lukas, the developer, prefers that close-up captures not be offered at all, so he has been adding a sentence to the prompt asking Claude to avoid them.

With the computer toolset (`computer_toolset_20260801`) in Claude's beta Messages API, he can remove the action from the schema. The toolset declares a family of members, such as `left_click`, `scroll` and `zoom`, and all of them start out enabled, zoom included. The model receives the family's tool with every member that was disabled through `configs` taken out of its schema. Lukas replaces the prompt sentence with this JSON `tools[]` entry:

```json
{
  "type": "computer_toolset_20260801",
  "configs": {
    "zoom": {"enabled": false}
  }
}
```

Zoom is then missing from the schema that the model is served, and the other members remain enabled by default.